**Q: New to the Claude API here. I defined a sentiment tool, sent in a tweet, and Claude just chatted back as if I were telling it about my day. Did I break something?**

Probably not. With `tool_choice={"type": "auto"}`, Claude decides whether to call any tool, and without a well-written prompt it may skip the one you intended. The Claude Cookbook "Tool choice" notebook (published May 15, 2024) set up this failure on purpose. It sent `claude-haiku-5-5` the tweet "Holy cow, I just made the most incredible meal!" with no instructions, and the model replied conversationally, asking what the person had cooked, instead of calling `print_sentiment_scores`.

Either write a prompt that says when to use the tool or force it with `{"type": "tool", "name": "print_sentiment_scores"}`. Forcing works on Claude Haiku 5.5, while Claude Opus 5.5, Claude Sonnet 5.5 and Claude Fable 5.1 return a 400.